A newly hired paraplanner spots a small dagger beside two funds in a client's drift analysis and wonders if it means they should be sold. It doesn't. In Anthropic's Claude for Financial Advisors plugin, the portfolio-rebalance-review skill uses the mark for fund health, a flag returned by the connected analytics platform. The skill places fund health with the holdings it describes, in the drift analysis's Current Allocation section, whichever read returns it: the Step 2b analytics or a further read offered in Step 6. Flagged holdings are marked †, and one line sits under the section: "† flagged by [platform]; not a recommendation". The platform's name fills the bracket, so the paraplanner can see who raised the flag and that it carries no advice.